The Twilio plugin for Claude handles how-to questions in five areas named in its marketplace listing. Users can ask how to send SMS, WhatsApp, RCS or Twilio Email; how to make and receive calls; how to build voice AI agents; how to verify users with OTP (one-time passcodes); and how to register for A2P 10DLC and toll-free messaging. In response, the listing says, Claude finds the right API, parameters and code samples.